During traffic spikes, a weather data provider pushes sign-in requests onto a queue that can lag by two minutes. Requests from AI agents come out the other end already expired, and the handler also rejects any token field missing from its list.

Both habits conflict with workload authorization grants for Claude Managed Agents, which are in beta and available by request. The grant is a JWT that Anthropic sends to the token endpoint to identify an agent, and it expires at most 45 seconds after it's issued:

```json
{
  "iat": 1796745600,
  "nbf": 1796745585,
  "exp": 1796745645
}
```

The server accepts a grant only while the current time is between `nbf` and `exp`, so a two-minute delay fails that check. As for extra fields, the authorization server should ignore any claims it doesn't recognize.